**Q: I've spent a while tuning regulatory-legal to our practice. I believe my setup carries over when the plugin updates, but I'd like to be sure, and to know how to keep adjusting it.**

You're right. The claude-for-legal plugin keeps your practice profile and configuration in this file, which survives plugin updates, so setup only has to run once:

```
~/.claude/plugins/config/claude-for-legal/regulatory-legal/CLAUDE.md
```

The profile isn't static and improves as you use the plugin. Skills tell you when an output relied on a default that you should tune. To change it, you can re-run setup, edit the file directly, or tell a skill to record a new position.